For time series data, `/explore-data`, a skill in the data analyst plugin of Anthropic's knowledge-work-plugins GitHub repository, lists six temporal patterns to look for. Trend is sustained upward or downward movement. Seasonality is a repeating weekly, monthly, quarterly or annual pattern. Day-of-week effects are differences between weekdays and weekends. Holiday effects are drops or spikes around known holidays. Change points are sudden shifts in level or trend. Anomalies are individual data points that break the pattern.